Sometimes a schema is valid and problems with Claude structured outputs continue anyway, for example after marking fewer tools as strict, flattening nested objects and splitting work across requests. At that point, copy the full schema definition that the Claude API request uses and send it along with your report. The report goes to Claude support, and https://support.claude.com/en/articles/9015913-how-to-get-support explains how to get in touch.